**Q: I'm new to Anthropic's Terraform provider and keep seeing `anthropic_beta_deployment`. What is a "deployment" here, and what does that data source give me?**

A: In the Anthropic Terraform provider, installed from the address `anthropics/anthropic` and currently in public beta, `anthropic_beta_deployment` is the data source that reads a Claude Managed Agents deployment. A deployment is a configured instance of an agent. It binds the agent to everything needed to run it autonomously: an environment, credentials, initial events and an optional schedule. The data source returns those pieces as read-only attributes such as `agent`, `environment_id`, `vault_ids`, `initial_events` and `schedule`. Because the provider is beta pre-release software, Anthropic warns that breaking changes may require updates to your configuration.